**Q: I keep two clones and a few worktrees of the same repository. Which one does a Claude Code `repo=` link open?**

It opens the clone or worktree where you most recently ran `claude`. Each time you run `claude` in a Git repository, Claude Code records that directory's path against the repository's GitHub `owner/name` slug, and it tracks clones and worktrees separately. The `repo` parameter of a deep link (a `claude-cli://open` URL that starts a Claude Code session) is resolved through that record.

Suppose you last ran `claude` in a worktree of `acme/payments`. A link with `repo=acme/payments` then starts in that worktree. The welcome header of the new session shows which path Claude Code picked, so check it to confirm that the right directory opened.